**Questions and answers for first-time users of the Leadfeeder plugin**

*What is the plugin for?*
The Leadfeeder plugin, found on the Claude marketplace, turns the companies that visit a user's website into sales pipeline, with the work done inside Claude. Its listing names five jobs: identifying high-intent accounts, researching buyers, finding the right contacts, personalising outreach and adding companies to lists.

*What should a newcomer type first?*
The listing tells new users to begin with "Set up my Leadfeeder brief". That phrase runs a readiness check of 30 seconds.

*Which skill performs that check?*
It is Getting Started, identified as `a-getting-started`.

*What does the check look at?*
It looks at three things and then runs a sample. The skill confirms that the Leadfeeder account is configured. It checks that ICPs exist, ICP being short for ideal customer profile. It verifies that visitors to the website are actually being tracked.

*Is it meant to be run every day?*
The skill is described as a one-time setup and readiness check. The daily task of reviewing visitor companies belongs to a different skill, Daily Visitor Brief.

*Where does the check fall in the order of work?*
It comes after installing the plugin and signing in with a Leadfeeder account, and it is meant to be run first, before a new user moves on to requests such as visitor briefs, company research, contact finding or outreach drafts.